**Approving one standard design system for a team**

A larger team may want one design system approved as its standard, with edits locked down. In Claude Design, both actions belong to a role that Anthropic introduced on June 17, 2026, while the product was in beta. The changelog calls it "a new admin role, which can approve a single standard system and lock down edits," and says larger teams get it.